**`client.organization.serviceAccounts.create` and `list` (Anthropic TypeScript SDK)**

`client.organization.serviceAccounts.create` adds a service account to an organization in the Anthropic TypeScript SDK. The method takes a params object, calls POST /v1/organizations/service_accounts, and returns a `ServiceAccount`. To enumerate them, `client.organization.serviceAccounts.list` takes a params object, calls GET /v1/organizations/service_accounts, and returns a `ServiceAccountsPageCursor`. The SDK property is spelled in camel case, `serviceAccounts`, while the URL segment is `service_accounts`.

```
client.organization.serviceAccounts.create({ ...params }) -> ServiceAccount
client.organization.serviceAccounts.list({ ...params }) -> ServiceAccountsPageCursor
```